At a town hall about a new AI program, a senior bioinformatician says she has heard these promises before. The head of research leaves unsure whether to treat the remark as resistance.

Anthropic's Enterprise AI Transformation Guide for Life Sciences treats such doubt as legitimate. Scientists, bioinformaticians and regulatory specialists, it notes, have seen plenty of tools that promised to make their lives easier and instead added burden. That history creates skepticism that deserves a direct response.

The guide also says what earns credibility with this audience: "Scientists respect leaders who flag the hard parts early instead of overpromising." For the head of research, that means answering the bioinformatician directly, accepting that her experience is a fair basis for doubt, and telling the scientists early where the AI program will be difficult.